The shared company profile of Anthropic's claude-for-legal plugins holds nine items, according to the legal-clinic cold-start-interview skill: practice setting, company name, industry, what the company sells, size, jurisdictions, regulators, risk appetite and escalation names. The skill says these should not be asked again if the profile exists. Plugin-specific questions, such as playbook positions, review framework, house style and supervision model, stay with each plugin.